**Q: Minimum provider block for Claude Platform on AWS in Terraform? Can I skip the account ID?**

No, the account ID has to stay. For Claude Platform on AWS, the Anthropic Terraform provider requires four arguments, and none of them is optional:

```hcl
provider "anthropic" {
  platform       = "aws"
  aws_region     = "us-west-2"
  aws_account_id = "123456789012"
  workspace_id   = "wrkspc_01AbCdEf23GhIj"
}
```

Replace the region, account number and workspace ID with your own values. `platform = "aws"` selects Claude Platform on AWS, `workspace_id` identifies the workspace, and `aws_region` is that workspace's AWS region. `aws_account_id` acts as a guard: the provider stops unless the AWS credentials it signs requests with belong to that account.